Conversation intelligence in Zocks, the AI assistant for financial advisors, is the capability that lets a firm see how its clients are being served. It shows which topics come up, how clients feel, and where service is thin, and it does so across every office and advisor. Zocks says this gives the firm the evidence to coach the rest of the team to the standard set by its top advisors.